**We might want more than one MakeBox plugin for GoHighLevel down the road. If I start with the email marketing one, will I need a separate plan for each plugin I add?**

No separate plans are needed, according to the Claude marketplace listing for Email Marketing for GoHighLevel. It states: "One MakeBox plan covers all the tools and all MakeBox plugins for GoHighLevel." That means the same plan applies to the email plugin, to the more than 700 actions the listing says MakeBox offers for GoHighLevel, and to any other MakeBox plugin for GoHighLevel.